**One admin accepts, and another organization's ZDR may turn on**

An acceptance made in a single organization can reach further than that organization: where organizations on Claude Platform are linked, zero data retention (ZDR) can become active in the others as well. For this reason, a company offering ZDR to its customers from multiple organizations finishes separating traffic in all of them first. Unlinked organizations each need their own acceptance of the **Platform Zero Data Retention terms**.